# Decision guide: which allowlist or blocklist activity type to filter on

The Compliance API activity feed (`GET /v1/compliance/activities`) reports on several lists with similar names. Choose values for the `activity_types[]` filter by the question you are asking.

**Which desktop extensions did an organization allow?** Use `desktop_extension_allowlisted` for additions to the organization's allowlist and `desktop_extension_removed_from_allowlist` for removals.

**Which desktop extensions were blocked globally?** The global blocklist is a separate list. `desktop_extension_blocklisted` records an addition to it, and `desktop_extension_unblocked` records a removal. An unblock therefore refers to the global blocklist, not to an organization's allowlist.

**Which extensions were uploaded or deleted?** Neither list answers this. Filter on `desktop_extension_uploaded` and `desktop_extension_deleted`, each of which covers two cases: a global action by an admin, or an org-scoped action by an org owner. A new version of an existing org-owned extension has its own type, `desktop_extension_version_uploaded`.

**Did the GitHub account allowlist change?** The organization's allowlist of GitHub accounts for the Claude GitHub App is reported by one type, `github_app_link_allowlist_updated`. It is recorded when the allowlist is turned on, when it is turned off, and when the accounts on it change.

**Which GitHub accounts can Claude Code features act on through an App installation?** An installation is a GitHub organization or user account where the Claude GitHub App or the Claude Approvals GitHub App is installed. `github_app_installation_linked` means one was linked to the organization, so its Claude Code features can act on that account's repositories through it. `github_app_installation_unlinked` means that route is no longer available.